Hermoso Ad Research, listed as a plugin in the Claude marketplace, can break down a video ad. It can also check ad copy, the written text of an ad, against Meta's advertising standards. The resulting video breakdowns and policy verdicts are written by an AI model run by Hermoso AI. The plugin is read-only and requires a Hermoso account.